Monday's sprint at a marina and boat storage business starts with one line: add AI chat for berth holders. The developer is tempted to open an editor right away, yet nobody has said what the chat should do or which systems it must reach.

Anthropic recommends planning work before building a customer support chatbot with Claude. First, decide whether Claude fits, using indicators such as a high volume of repetitive queries, a need for quick information synthesis, 24/7 availability, peak-period scaling and a consistent brand voice. Second, outline the ideal chat interaction, which defines how and when customers are expected to interact with Claude and helps determine the technical requirements. Third, break that interaction into its unique tasks, so that each can be prompted and evaluated.

For the marina, the outline might show that storage quotes call for a pricing API, a requirement worth knowing before any Claude API code is written.